`AsyncAnthropicBedrock()` follows the same rule as the synchronous `AnthropicBedrock()` in the `anthropic` Python SDK 1.x: the constructor raises `ValueError` when no AWS region can be found from any source. The failure happens as the client object is created, before any request is sent. On 0.x the same call logged a warning and carried on with `us-east-1`.

```python
# No region configured anywhere
client = AsyncAnthropicBedrock()
# 0.x: warning, then us-east-1
# 1.x: ValueError
```